**An MCP config with a `command` and no `type`**

In the Python Agent SDK, a server configuration dict that has a `command` string but no `type` key is still valid. The stdio variant lets you omit `"type": "stdio"` so that it stays backwards compatible. Arguments go in an optional `args` list of strings, and an optional `env` dict holds string keys and string values. This shape is named `McpStdioServerConfig`.

```python
minimal = {"command": "my-mcp-server"}

full = {
    "type": "stdio",
    "command": "python",
    "args": ["server.py"],
    "env": {"LOG_LEVEL": "debug"},
}
```